**Leaving a deploy unconfirmed does not freeze the agent**

An operator holds off on confirming a deploy call and assumes that everything else has stopped too. In Claude Managed Agents (beta), that assumption fails when the agent can work during open calls: only the deploy call is held, and other activity goes on. The client should be ready to respond to any call that might need a decision and to each of the agent's custom tools. This one-call reach is how approvals behave in sessions with async tools.